A developer of a market-research agent lets users swap integrations during a session. To keep prompts stable, he registers each replacement under the name of the tool it replaces. Most swaps succeed, but one returns a 400: the new tool is a different type of tool from the one that held the name.

This follows from how names work under the Claude API beta `inline-tools-2026-09-15`, which lets a `tool_addition` block in an appended `role: "system"` message define a tool by value. Sending a same-name definition is supported when the description or schema changed, and it replaces the tool from that message on. Reusing a name for a different type of tool is a 400.

For that swap he gives the new tool a name of its own in its `tool_addition`, and withdraws the old tool with a `tool_removal` by reference.